**`Params.OutputConfig.Format.Schema`, `parsed` and `reply.parsed_output`**

These names locate structured output results on the Claude SDK's message thread helper (beta header `message-threads-2026-08-12`) in Go, PHP and Ruby. In Go, `Params.OutputConfig.Format.Schema` points to the struct that `Send` unmarshals into. In PHP, `parsed` is set on the text blocks by `send()` when `outputConfig` names a model class. In Ruby, `reply.parsed_output` holds the result once `thread(...)` has received this argument:

```ruby
output_config: {format: MyModel}
```

All three SDKs fix the format when the helper is created.